**Q: Were safety refusals filtered out of Anthropic's solve rates for output caps? I'd assume they were excluded as noise.**

They were kept in and counted as failures. In Anthropic's internal repository-task benchmark for output caps, Claude Opus 5.5 had two attempts end in a safety refusal in each of its two 16,384-token runs, and one in each of its 64,000- and 128,000-token runs.

Claude Fable 5.2 drew no refusals at 16,384 or 64,000. At 128,000, one attempt drew a refusal and another was stopped by a safety monitor in the evaluation environment before it finished. Both count as failures in the reported 78.2%. The stopped attempt's changes up to that point passed the tests, and leaving that attempt out would give 78.8%.